**`e` and `next` in a Claude Code `tool.call` hook**

In a Claude Code mod, a `tool.call` hook receives three arguments: `$` (the mods API), `e` (the event), and `next` (the next handler). `e.tool` holds the name of the tool. The tool's arguments are fields directly on `e`: a Bash call has `e.command`, and an Edit or Write call has `e.file_path`. Calling `next(e)` lets the call continue, and Claude Code then runs the permission check followed by the tool itself.

```javascript
on('tool.call', { tool: 'Bash' }, async ($, e, next) => {
  $.ui.log(e.tool + ': ' + e.command)
  return next(e)
})
```